**Return type for a `BetaRunnableTool` lambda in Java? Plain `String`?**

It's `BetaToolResultBlockParam.Content`, so a plain `String` has to be wrapped. In the beta tool runner of Anthropic's Java SDK, the function that executes when Claude calls a tool returns text through `BetaToolResultBlockParam.Content.ofString(...)`. A numeric result needs one more step: convert it to a string first, for instance with `String.valueOf`, and then wrap it. Assuming an input class `CalculateSum` with public `double` fields `a` and `b`:

```java
import com.anthropic.models.beta.messages.BetaToolResultBlockParam;

BetaRunnableTool calculateSum = BetaRunnableTool.of(
    CalculateSum.class,
    input -> BetaToolResultBlockParam.Content.ofString(
        String.valueOf(input.a + input.b)));
```

Structured data such as a JSON object follows the same rule: encode it as a string before passing it to `ofString`.